**`doctor` and heartbeats refused with 401 or 403**

`claude self-hosted-agent-proxy doctor` finds the cause when the `/readyz` endpoint of Claude Code's self-hosted Agent Proxy answers 503 and the proxy's log shows heartbeats refused with status 401 or 403. Run it on the proxy's machine as the proxy's account, by the full path of its `claude`:

```
claude self-hosted-agent-proxy doctor
```

Read the `API:` line. A passing line means that you should contact your Anthropic account team. A failing line carries a message, and you apply the fix for that message.